**Ready**, shown on an MCP tunnel's page in claude.ai, says nothing about whether the tunnel client is connected. In Claude Enterprise, when adding a connector fails or the connector has no tools, the first point to check on the request's path is the connection of the tunnel stack. That means checking the tunnel client's connection separately, even if the page displays **Ready**.